**OpenAlex connector: literature search**

The OpenAlex connector gives Claude access to OpenAlex, an open index of scholarly research. Its marketplace listing says that with the connector Claude "can search the literature the way a librarian would." Three sample requests illustrate the claim: the most-cited papers on a topic since a given year, recent open-access reviews, and everything that a particular lab has published.